**Q: As far as I can tell, the SNOMED CT Terminology connector for Claude just passes requests along and keeps nothing afterwards. Have I got that right?**

Yes, that matches how its marketplace listing describes it. The SNOMED CT Terminology connector runs as a stateless proxy to the configured Snowstorm instance, the backend that serves the SNOMED CT clinical terminology. Stateless here means that the connector holds no query content or personal data between requests. That statement describes the connector itself, which SNOMED International builds and maintains.